**Checklist for carrying my own Compose files past 0.15.0**

*Docker Compose, self-hosted Claude Managed Agents 0.15.0, with an extra Compose file and mounts of my own. What must I edit for the new release?*

Four things change when you upgrade from 0.15.0 or earlier, because the new release keeps its Compose files one level down in `compose` and uses different paths inside containers:

1. Relative paths in your own Compose files go up a level, so `./bin` becomes `../bin`.
2. The server's service in your own Compose files changes from `cma-onprem` to `cma-server`.
3. Container paths under `/etc/cma-onprem/` move to `/etc/cma-server/`.
4. Container paths under `/run/cma-onprem/` move to `/run/cma-server/`.

Make the edits in the new `.env`, `compose.config.yaml`, and Compose files, or the server can't find your files. In `volumes:` lines, leave the host path's name alone.